**Baseline and locked configurations in Claude Code**

Anthropic's "The enterprise guide to securing coding agents," dated November 23, 2026, describes two central configurations for Claude Code that go beyond the product's defaults. The one labeled "baseline" establishes alternative defaults, a starting point that individual developers can add to. The one labeled "locked" fixes a set of rules that cannot be changed at the developer level. Where an admin applies them depends on the kind of session: local sessions are configured in managed settings, while cloud sessions are configured in claude.ai admin settings.